A campground's reservation chat notices when Claude asks for a site-price lookup and runs it, but the developer is unsure what to record in the history and how the camper gets a proper sentence back.

Client-side tool use on the Claude API is a round trip. Anthropic's Python support chatbot for `claude-opus-5-6` starts it when the last content block has type `"tool_use"`:

```python
if response_message.content[-1].type == "tool_use":
    tool_use = response_message.content[-1]
    result = self.handle_tool_use(tool_use.name, tool_use.input)
    self.session_state.messages.append(
        {"role": "assistant", "content": response_message.content}
    )
    self.session_state.messages.append(
        {
            "role": "user",
            "content": [
                {
                    "type": "tool_result",
                    "tool_use_id": tool_use.id,
                    "content": f"{result}",
                }
            ],
        }
    )
    follow_up_response = self.generate_message(
        messages=self.session_state.messages,
        max_tokens=2048,
    )
```

`handle_tool_use` runs the function named in `tool_use.name` with the arguments in `tool_use.input`. Claude's full content list is saved as the assistant turn, and the result follows it. `generate_message`, a wrapper around `messages.create`, then makes a second API call, and the text in that response is what the camper reads.